A financial analyst receives quarterly reports in which the figures she needs sit in bar charts and dense tables, not in the paragraphs. She asks a colleague whether any Claude plugin is meant for numbers that live inside graphics.

Her colleague points to LlamaParse, a plugin in the Claude marketplace that lets Claude read, search, and pull structured data from documents. According to its listing, LlamaParse is especially helpful for documents with embedded visuals, and it names charts, images, and tables. The listing explains that these elements "require structured visual parsing to extract accurate numbers."

Her reports fit that description, since the values are carried by the visuals themselves. The plugin requires a LlamaParse account, so she would need one before trying it on a report.